**Q: We run support in Zendesk. When the Zoom plugin's example adds a note to the ticket after a co-browse session, it's marked as not public, right?**

Right. In the customer support co-browsing guide of the partner-built Zoom plugin, kept in the anthropics/knowledge-work-plugins repository on GitHub, the Zendesk example passes `public: false` with the comment. It calls `zendesk.tickets.addComment(ticketId, {...})`, and the comment body says that the Zoom Cobrowse session completed and gives the session's PIN and duration:

```javascript
// Add cobrowse note to Zendesk ticket
await zendesk.tickets.addComment(ticketId, {
  body: `Cobrowse session completed. PIN: ${pin}. Duration: ${duration}`,
  public: false
});
```

The PIN is the code that the customer shares with the agent so that the agent can join and see the customer's page.